**Test specification: forced prefix check failure in staging (Python SDK)**

*Purpose.* On the Claude API, Claude Fable 5.1, Claude Opus 5.5, Claude Sonnet 5.5 and Claude Haiku 5.5 can respond in two ways when a thinking block fails the prefix check, meaning `system`, `tools` or an earlier message changed after the block was produced. The request gets a 400 error, or it gets none. This test records which one a given request receives.

*Fixture.* `saved_messages` is a conversation that had no system prompt, contains a thinking block produced by Claude Fable 5.1, and ends with a new user message.

*Action.* Introduce a system prompt, target the same model, send the beta header, and omit `prefix_mismatch_behavior`, the setting that would otherwise fix the outcome:

```python
response = client.beta.messages.create(
    model="claude-fable-5-1",
    max_tokens=16000,
    system="Answer briefly.",
    thinking={"type": "adaptive"},
    messages=saved_messages,
    betas=["thinking-binding-controls-2026-08-01"],
)
print(response.input_transformations)
```

Editing an existing system prompt serves equally well.

*Outcomes.*

| Observed | Record as |
| --- | --- |
| 400 error saying `bound to a different conversation` | Error case |
| 200, with `thinking_mismatch_allowed` entries in `input_transformations` | No-error case; each entry names a failing block that reached Claude |
| 200, with an empty `input_transformations` | Inconclusive; no block failed |

*If inconclusive.* Inspect the fixture and confirm that it holds a thinking block from Claude Fable 5.1, then rerun.

*Assertion rule.* The test must accept either of the first two rows. A result applies to that request alone and carries no promise for later ones, so the production code needs a path for the 400 error and a path for failing thinking that reached Claude.